**Q: I expected `response.content` from the Claude API to be the reply text, and my code treats it as a string. What is it really?**

It's an array of blocks. The `content` field that `messages.create` returns is not a string; each element in it is a block with a `type`.

For a basic text reply the array usually holds just one block, of type `text`, and the words you want are in that block's `text` field. "Usually" matters, though. Claude can return multiple blocks in one response, such as text, tool calls and thinking. So treat `content` as a list of typed pieces: loop over it, check each block's `type`, and read `block.text` from the ones whose type is `text`.